# Federation Issuers in the Claude Platform's Beta Organization API

The Claude platform's beta organization API includes a group of endpoints for federation issuers, which belong to workload identity federation (WIF). The group has five operations: Create Federation Issuer, List Federation Issuers, Get Federation Issuer, Update Federation Issuer and Archive Federation Issuer. All five sit under one path, `/v1/organizations/federation_issuers`.

## Authentication

One credential rule covers the whole group. A request to any of the five operations must carry an OAuth access token with the `org:admin` scope. Admin API keys are not accepted, and this applies to listing or getting issuers as much as to creating, updating or archiving them.

The token can come from either of two places. The first is a login command that names the scope:

```
ant auth login --scope org:admin
```

The second is a workload identity federation rule. Anthropic's API reference points to the guide "Manage WIF with the Admin API" from each of the five operations.

## Signing keys and polling

Anthropic periodically fetches a federation issuer's signing keys in the background, a process called automatic JWKS (JSON Web Key Set) polling. The API describes the state of that process with an object named `BetaFederationIssuerPollStatus`. Its fields summarize the most recent fetches, and their purpose is to let the health of the JWKS endpoint be monitored.